Organizing a ClickUp workspace into folders and lists from Claude involves seven tools. A folder is made with `clickup_create_folder`, fetched with `clickup_get_folder` and changed with `clickup_update_folder`. A list is made with `clickup_create_list`, or with `clickup_create_list_in_folder` when it goes in a folder, then fetched with `clickup_get_list` and changed with `clickup_update_list`. All seven are tools of the ClickUp connector in the Claude marketplace.